During long sessions, a technical writer has Claude Code delegate many short research jobs to subagents, the helper agents it starts for separate pieces of work. When she opens `/tasks` to check progress, she also sees an entry for helpers that finished hours ago, and she never looks at it.

That entry is the **Earlier in this session** row, which lists subagents that have ended. Claude Code hides the row when `CLAUDE_CODE_SUBAGENT_HISTORY` is set to `0`. Since she works on Windows, she sets it in PowerShell before launching:

```powershell
$env:CLAUDE_CODE_SUBAGENT_HISTORY = "0"
claude
```

A value set this way lasts only for that terminal session. To hide the row every time `claude` runs, she can place the same variable under the `env` key in `~/.claude/settings.json`.